**Seeing a list response's pagination envelope**

List commands in the `ant` CLI fetch further pages automatically and apply a `--transform` expression to each item. To work with the pagination envelope that wraps the items in a Claude API response, or to view the body's JSON bytes as they arrived, select `--format raw`. Auto-pagination is then off, and any GJSON transform targets the envelope.

```bash
ant beta:agents list --format raw
```

This command lists agents, which are in beta. If the aim is only to print a string without its JSON quotes, the right flag is `--raw-output`.